A construction bidding tool reads project specifications from a Model Context Protocol (MCP) server, where each one is exposed as a resource. The developer wants to upload a specification as a file rather than put it in the message body, and her workaround is a home-made function that repackages each resource.

The Anthropic SDK covers this with its resource-to-file helper, one of the client-side MCP helpers for apps that manage their own MCP connection. It converts an MCP resource into a file object for upload. In Python:

```python
from anthropic.lib.tools.mcp import mcp_resource_to_file

resource = await mcp_client.read_resource(uri="file:///path/spec.txt")
file = mcp_resource_to_file(resource)
```

TypeScript offers `mcpResourceToFile(resource)`, C# `BetaMcp.ResourceToFile(resource)`, Go `mcp.ResourceToFile(resource)` and PHP `BetaMcp::resourceToFile($resource)`. Java and Ruby use plural names: `BetaMcp.mcpResourceFiles(resource)` and `Anthropic::Mcp.resource_to_files(resource)`.